A help-desk product is about to ship a slimmer prompt: a long policy text leaves the `system` field of its Claude API requests. Hundreds of customer chats will be open at the moment of deployment.

For those open chats, the release is an edit to the conversation. Moving content out of `system` or `tools` changes the prefix they were built on. The safe rollout stores each conversation's original `system` and `tools` bytes and keeps sending them to that conversation, while only new conversations get the new bytes. If the harness cannot do this, in-flight conversations take one cold prompt cache miss. There is a heavier consequence on models that run the preserved-thinking check, which ties each thinking block to the conversation that produced it. Where that check is enforced, the open chats are rejected until their thinking blocks are dropped.